"I awaited it, so where are my bytes?" A developer at a 3D-printing shop wants to pass a file stored on Claude Platform to a checksum routine. The routine expects raw content, but the value she hands it is an object describing a response.

Downloading from the Claude Files API in the TypeScript SDK takes two awaits. The first, on `client.files.download()`, gives a response object. The second, on that object's `arrayBuffer()` method, gives the content.

```typescript
import Anthropic from "@anthropic-ai/sdk";

const client = new Anthropic();

const response = await client.files.download("file_011CNha8iCJcU1wXNR6q4V8w");
const bytes = await response.arrayBuffer();
```

Her checksum routine should receive `bytes`, wrapped as `Buffer.from(bytes)` if it works with Node.js buffers. The argument to `download` is the file's ID string. This call uses `client.files` with no beta header, which requires SDK 0.119.0 or later, and the Files API is absent from Amazon Bedrock and Google Vertex AI.